**Q: Mac admin here. Our managed preferences profile for Claude Code has `cleanupPeriodDays` inside the `Settings` key, and it was being honored, but now it isn't. What happened?**

Claude Code 2.1.345, released December 10, 2026, changed how macOS managed preferences profiles are read. Both `cleanupPeriodDays` and `desktopSessionCleanupPeriodDays` went back to being ignored when placed under `Settings`, which is how they behaved before version 2.1.341. The fix is to move the keys in your profile so that they sit outside `Settings`. Check both of them while you're editing, because the change applies equally to `cleanupPeriodDays` and to `desktopSessionCleanupPeriodDays`.